**How to find Reco and check its marketplace label**

1. Open https://claude.com/marketplace/plugins/reco. This address belongs to the Claude plugin marketplace on claude.com, and it leads to the listing for the plugin named Reco.
2. Read the label shown with the plugin's name. For Reco, the wording is "Anthropic verified".
3. Look for the "Plugin source" entry on the same page, which offers a "View source" link.

Someone who is asked whether Reco is marked as verified in the Claude plugin marketplace can answer yes, because "Anthropic verified" is the mark that its claude.com listing displays.